**Q: I've run high-availability systems for years and I'm wary of AI-written code. What has Stripe's CEO said about reliability?**

Patrick Collison set out both goals on Office Hours with Boris Cherny: "Stripe operates with five and a half nines of reliability. At the same time, we want to be developing and launching new products and features extremely quickly." He described one Stripe engineer who merged 600 AI-written pull requests in six months with a single revert, meaning only one merged change was undone. Collison also said he expects AI to raise the quality of Stripe's code. That last point is his expectation about the future.